# How to apply the signing gate in the dpa-review skill

The dpa-review skill, part of the privacy-legal plugin in Anthropic's claude-for-legal repository, separates two activities. Reviewing a Data Processing Agreement (DPA) counts as research. Signing it, or instructing someone to countersign on the company's behalf, is the consequential act, and the skill places a gate in front of it. These are the steps that it gives Claude.

**Step 1: Recognize a signing action.** The gate applies before signing or countersigning, and this includes returning an executed version, consenting to automatic execution on a counterparty platform, and instructing a signatory to execute.

**Step 2: Check the user's role.** Claude reads the `## Who's using this` section of the plugin's configuration file:

```
~/.claude/plugins/config/claude-for-legal/privacy-legal/CLAUDE.md
```

**Step 3: If the Role is Non-lawyer, state the stakes and ask.** The message opens: "Signing a DPA is a legal act — it binds the company to specific data-protection obligations that flow to regulators and data subjects. Have you reviewed this with an attorney?"

**Step 4: If the answer is no, generate a brief.** Claude produces a one-page summary for the user to bring to an attorney. It names the counterparty and the direction (whether the company is processor or controller), lists the terms that deviate from the team's DPA playbook and how they were resolved, notes any open fallback decisions, and sets out three things to ask the attorney before executing.

**Step 5: Wait for confirmation.** The skill's rule is "Do not proceed past this gate without an explicit yes."